**Q: My debugging requests to Claude Code tend to be a single sentence. Has Anthropic published an example of what a fuller one looks like?**

The appendix of Anthropic's guide "Scaling agentic coding across your organization" has one, called the "content-rich prompt example". It also starts with a one-line task:

```
claude-code --task "Debug authentication failure in user dashboard - getting 500 errors on login attempts"
```

That line is then paired with supporting material under separate headings: environment information, full error information, the browser console error, reproduction steps, expected vs. actual behavior, relevant code files, visual context, additional context, and a "What I've tried" list of the fixes already attempted.